# Troubleshooting date ranges in Get Activity Summaries

These entries apply to `GET /v1/organizations/analytics/summaries`, the Claude API's beta endpoint for organization-wide daily activity. It serves Claude Enterprise organizations and requires an API key with the `read:analytics` scope.

**An error says the date is too recent.** Summaries typically trail by one day, and the lag varies by query. The error message names the latest available day, so use that day or an earlier one as `starting_date`.

**The last day of the range is missing.** `ending_date` is exclusive. A request with `ending_date=2026-09-15` ends with the entry for 2026-09-14. Set it one day past the last day you want, keeping in mind that it can be at most today. If you want everything up to the newest data, omit the parameter: it defaults to the most recent available day + 1, so the last entry is the most recent available day.

**The report needs data from 2025.** The earliest allowed `starting_date` is 2026-01-01. The parameter is required, it is inclusive, and like `ending_date` it is a UTC date written as YYYY-MM-DD.

**The range is longer than a year.** A single request may span no more than 366 days, which caps the series at 366 entries. Split a longer period into consecutive requests. Because the start is inclusive and the end is exclusive, one request's `ending_date` can be reused as the next request's `starting_date` without repeating a day.

**A stored value no longer matches the API.** Figures may be revised by a few percent in the days after they first appear. Fetch the recent days again and replace the stored values.